**Accounting note: accruing for Claude bought through a cloud marketplace**

*Applies to Claude Platform on AWS and Claude in Microsoft Foundry.*

**Unit on the invoice.** Both products invoice in Claude Consumption Units (CCUs) rather than per MTok (million tokens). The CCU exists only for invoicing on certain Marketplace Platforms, and these two are examples. One hundred CCU represent $1.00 USD of fees owed.

**No prepayment.** Neither product offers prepaid credits. The payment model is arrears only, also called postpaid: usage happens first and is paid for afterward, so there is no credit balance to purchase or draw down.

**Two clocks.** Metering and invoicing run on different schedules. Anthropic reports CCU quantities every hour, to AWS Marketplace for Claude Platform on AWS and to the Azure Marketplace for Claude in Microsoft Foundry. Invoices follow monthly. An accrual taken partway through a month therefore rests on metered CCUs that haven't been invoiced yet.

**Tax.** Metered CCUs are pre-tax on both products. AWS Marketplace handles tax for Claude Platform on AWS, and the Azure Marketplace handles it for Claude in Microsoft Foundry. An amount derived from a CCU count excludes tax.

**Azure illustration.** Azure Cost Management shows aggregated CCUs for Claude in Microsoft Foundry. If the aggregate so far is 64,000 CCU, the fees owed are $640.00 USD before tax. The Azure bill presents Claude usage as a single CCU line item, so a ledger that mirrors the bill has one line for it.